**Can Claude Code suggest our plugin to projects that depend on our SDK?**

Yes, with the `manifestDeps` signal in the plugin's `relevance` block in `marketplace.json`. It matches dependencies declared in package manifests Claude has read this session. Each entry has the shape `{ "file": "...", "pattern": "..." }`, and both values are regular expressions rather than globs. Here, `<SDK_PACKAGE>` stands for your npm package name:

```json
"signals": {
  "manifestDeps": [
    {
      "file": "[/\\\\]package\\.json$",
      "pattern": "\"<SDK_PACKAGE>\"\\s*:"
    }
  ]
}
```

Up to 10 entries are allowed, with each value at most 256 characters. Claude Code skips manifest files larger than 512 KB.